**So I built an MCP server with a handful of tools, and some of them come and go at runtime. How do I declare that it has tools, and that it can notify clients when the lineup changes?**

Both things go in the `tools` field of `ServerCapabilities`, the Model Context Protocol (MCP) object describing what a server supports. In the 2026-07-28 schema, `tools` is present if the server offers any tools to call. An empty object gives minimum baseline support:

```json
{
  "tools": {}
}
```

The optional boolean `listChanged` indicates whether the server supports notifications for changes to the tool list. For a server that supports them, declare:

```json
{
  "tools": {
    "listChanged": true
  }
}
```